**Following MCP task state without a task event type**

A client tracking an MCP task's state transitions either polls `tasks/get` or keeps a `subscriptions/listen` stream live and reads `notifications/tasks`, according to SEP-3415. That proposal, the Model Context Protocol Events extension created on 2026-10-05, floats an event type for the purpose, `mcp.task.updated` with arguments `{taskId}`, but only as an open question. The same undecided status applies to `mcp.resource.updated`, whose arguments would be `{uri}`, and to `mcp.{tools,resources,prompts}.list_changed`. None of the three is defined by the extension.